Text in a live cricket commentary app appears word by word, so the shared request settings switch on incremental delivery. Just before the first ball, the backend sends one call that asks for no reply and only loads the long style guide. That call comes back with `invalid_request_error`.

The call is a cache pre-warm: a Claude Messages API request with `max_tokens: 0` that writes the prompt cache at a `cache_control` breakpoint and generates nothing. It cannot be streamed. Setting `stream: true` implies output, and a zero-token budget cannot produce any, so the API rejects the combination. The fix is to leave `stream` off this one request while the commentary calls keep it. In Python:

```python
import anthropic

client = anthropic.Anthropic()

client.messages.create(
    model="claude-opus-5-6",
    max_tokens=0,
    system=[{
        "type": "text",
        "text": "...long commentary style guide",
        "cache_control": {"type": "ephemeral"},
    }],
    messages=[{"role": "user", "content": "warmup"}],
)
```

The response arrives with an empty `content` array and `stop_reason: "max_tokens"`.